`live-stream-status` is the live stream event documented for the Zoom Video SDK for Web in the events reference of the Zoom plugin, a partner-built Claude plugin in Anthropic's knowledge-work-plugins repository. It fires when the live stream status changes. The handler receives one argument, a value of type `LiveStreamStatus`, which the reference names `status`:

```typescript
client.on('live-stream-status', (status: LiveStreamStatus) => {});
```